**What a workflow run adds to the bill**

A run of a dynamic workflow in Claude Managed Agents (beta) is the server's background execution of a program that an agent wrote to coordinate many agents. The run itself is unpriced, so starting one adds no fee. What gets charged is the token use of the run's agents, at the rates of whichever model each agent uses, exactly as for any other tokens in the session. The Claude Managed Agents pricing page lists all of a session's charges.